A software vendor has a workspace where Anthropic retains no prompts and the safety records go to the vendor's own bucket. A developer proposes reusing it for a new clinic-notes prototype whose inputs contain protected health information (PHI), reasoning that the company has a Business Associate Agreement (BAA) with Anthropic and that zero retention sounds like the safest place.

That workspace is the wrong destination. It uses Enterprise Frontier Safeguards (EFS), the beta Zero Data Retention offering for eligible organizations using Claude's most capable models. EFS is not a HIPAA-eligible service, and the vendor's BAA does not cover it.

The rule is direct: PHI must not be sent to a workspace that uses EFS. Neither the customer-owned bucket nor the absence of retention at Anthropic alters that, so the prototype's requests have to stay out of the EFS workspace.